**I named our deployment role `anthropic-efs-terraform` and the S3 bucket refuses it. What's going on?**

The name is the cause. The bucket policy that the Terraform setup file creates for Enterprise Frontier Safeguards (EFS) on Claude Platform refuses any IAM role whose name begins with `anthropic-efs-`. It makes one exception, for roles in the bucket's own AWS account that have no path and whose names start with `anthropic-efs-`, then the bucket's 20-character digest, then a hyphen. That digest is built from `organization_id`, `user_profile_id` and `bucket_name`.

For any role of yours that needs the bucket, including the one that runs Terraform, keep `anthropic-efs-` out of both the name and the path. Don't edit the bucket policy to make room for it, since that policy should not be changed after the apply.